Each goal for improving a planner-and-workers LLM system has a matching change. Better performance comes from running workers concurrently with asyncio. A failed worker gets another attempt through retry logic. Separate outputs become a combined result when a further LLM merges them in a synthesis phase. The breakdown itself can be tuned by trying other planner strategies, for example requesting a larger or smaller number of subtasks. All four are extensions that the Claude Cookbook suggested on December 19, 2024 for its Python orchestrator-workers example.